**Q: Where do the values for `{bundle_id}`, `{target_id}`, `{credential_id}` and `{domain_id}` in Claude Tag API paths come from?**

Each one is the `id` field of the matching resource, so you take it from the resource and put it in the path. The prefix tells you which kind you're holding:

| Path placeholder | Resource | Prefix |
| --- | --- | --- |
| `{bundle_id}` | Bundle | `capp_` |
| `{target_id}` | Bundle target | `btgt_` |
| `{credential_id}` | Bundle credential | `apc_` |
| `{domain_id}` | Domain entry | `apr_` |

Take care with `apc_` and `apr_`, which differ by one letter. An `id` that isn't a valid identifier of its kind returns `400`. The Claude Tag API is a beta available only to Claude Enterprise organizations.